Six months after a one-day AI workshop, a training coordinator at an engineering consultancy notices that what her colleagues learned already feels dated. She asks how a company close to the technology keeps its staff current once the first week is over.

Anthropic's answer, given in its August 20, 2026 post on Claude Academy, is "ever-boarding," its term for always-on onboarding. After initial onboarding, Anthropic offers employees a variety of these programs. They deeply explore AI's capabilities and limitations, and they cover evidence-based practices for working on human-agent teams, meaning teams in which people work alongside AI agents. Anthropic's stated reason is the pace of change: in a field moving this fast, continuous learning is an expectation for every role. Claude Academy, Anthropic's educational resource for AI users, mirrors this internal approach to instruction.